Sensitivity label blocking in Claude for Excel, PowerPoint, Word, and Outlook stops Claude from reading a document or email that has a Microsoft Purview label the organization chose to block. It does not extend to text that a user pastes or types. If someone copies a paragraph out of a blocked Word document and pastes it elsewhere, the pasted paragraph is outside what the setting covers. The feature is available on Enterprise plans and applies when signing in with an account in the Claude organization.